**End-of-season teardown at a sailing school**

When the season closes, a sailing school's agent removes what it no longer needs, calling the Claude API with the school's key from a `limited` cloud sandbox. The developer, preparing for the restrictions in Claude Managed Agents (beta, header `managed-agents-2026-04-01`), wonders whether to rewrite the teardown.

Provided that the key comes from the session's organization, these calls are not affected by the sandbox errors:

- archiving agents, sessions, environments or deployments
- deleting sessions or environments
- reading or deleting session resources
- archiving or deleting vaults or vault credentials

The last item carries a warning. A removed credential, or every credential in a removed vault, can't be used again, and creating a replacement from the sandbox can fail with any key. When replacement is the goal, both calls should come from the developer's machine, CI or servers.